Plan files on demand, a re-read following every edit, the full test suite after every change: instructions like these look as if they must inflate a Claude agent's bill. A team that removed them from a dated prompt opener predicted a cut of ~32% and measured no saving. Spotting such ritual is the job of the prompt audit in an eval-driven cost-reduction search, and the case shows its limit. The audit identifies faults, while only measurement prices them.